CreateEnvironment, ListEnvironments, GetEnvironment and UpdateEnvironment are basic operations on environments, which sessions reference in Claude Managed Agents (beta). CreateEnvironment makes a new environment and ListEnvironments lists them, both at `/v1/environments`. GetEnvironment returns one environment's details and UpdateEnvironment changes it, both at the ID-specific path.

```
POST /v1/environments                   # CreateEnvironment
GET  /v1/environments                   # ListEnvironments
GET  /v1/environments/{environment_id}  # GetEnvironment
POST /v1/environments/{environment_id}  # UpdateEnvironment
```